**Q: Which fields can I sort skill usage by? Also, my sort worked until I added a per-user breakdown, and now it returns 400.**

On the Claude API's beta endpoint `GET /v1/organizations/analytics/skills` (Claude Enterprise plan, `read:analytics` scope), `order_by` accepts `skill_name`, `attributed_list_price`, `distinct_user_count`, `estimated_overage_spend` or `invocation_count`. The default is `skill_name`, and an unsupported value returns 400.

Your error comes from a separate rule. Sending `order_by`, or `order` without `order_by`, returns 400 when the request also has `group_by[]` or a filter on `product`, `rbac_group_id` or `user_id`. Drop either the sort parameters or the breakdown. This request is valid:

```
GET /v1/organizations/analytics/skills?date=2026-03-02&order_by=distinct_user_count
```